`x-api-key` and `Authorization` are the headers that can carry a credential to the Claude API. When a request arrives with neither one, the API responds with 401 `authentication_error`. Programs built on the Python or TypeScript SDK do not see that response when they have no credential at all, because those two SDKs fail before they send the request. A handler written to catch a 401 therefore has nothing to catch in that situation.